Claude can suddenly stop asking a Team or Enterprise user to confirm a Microsoft 365 connector tool such as `outlook_send_mail` if that user chose Always allow for it in the past. The old choice can become active the moment the limit on that tool ends, and other users become free to make the same choice. Organizations with HIPAA enabled don't see this, since their limit remains. The trigger is an admin setting the tool to Always allow on or after November 9, 2026, saved on every Microsoft 365 connector that the organization has.